A business development lead at an events agency has a prospect who has gone quiet, and he needs a timely reason to write again.

The S&P Global plugin's tear-sheet skill addresses this in its Sales/BD template, a briefing for client meetings. The Recent News & Developments section ends with upcoming catalysts, meaning events still ahead, under a "Coming Up:" label. Examples include upcoming earnings dates, pending divestitures, product launches, investor days and regulatory milestones. Claude is told to pull them from earnings call commentary and from M&A data on pending transactions.

According to the template, these events create natural engagement windows for sales outreach and are often the best reason to reach out. It illustrates the idea with an opening line: "I noticed you have your Investor Day coming up in Q2...".